An online shop's support agent, written in Go, lets a supervisor reject refunds that Claude proposes. The developer has written the rejection check but wonders how Claude learns about a refusal, and she has started sketching code to append a "refund rejected" message by hand.

That code is unnecessary with `BetaToolRunner`, the beta tool loop in the Anthropic Go SDK's `toolrunner` package. When the approval check at the top of a tool's handler returns an error, the runner sends it back to Claude as a `tool_result` (the block that reports a tool call's outcome) with `is_error: true`. The refund code further down the handler never runs.

```go
if !approved(input.OrderID) {
    return anthropic.BetaToolResultBlockParamContentUnion{}, fmt.Errorf("denied by the user: %s", input.OrderID)
}
```

Here `approved` and `input.OrderID` are the shop's own. The check must precede the refund code and tolerate parallel calls, since one turn's handlers run concurrently.